**Q: I supervise a housing clinic. My assumption is that if Westlaw comes back nearly empty, the research-start skill won't quietly pad the list with cases Claude remembers. Is that right?**

Yes. The research-start skill in the legal-clinic plugin of Anthropic's claude-for-legal repository has a rule called "No silent supplement." When a query to a configured research tool, such as Westlaw or CourtListener, returns few or no results for a specific rule or case, Claude is told to say so and stop. The instruction reads: "Do NOT manufacture citations from web search or model knowledge to fill a thin result set without asking." The skill produces leads rather than authoritative citations by design, and students run the citations down themselves.